**Registered our root, but a sub-CA signed the proxy's cert. Fine?**

*Root to sub-CA to leaf is how we do everything. The leaf's extended usage lists only client authentication, if that matters.*

Both details break the requirements for MCP tunnels on Claude Platform (research preview). The server certificate, which the tunnel proxy presents during inner TLS, has to be signed directly by a CA registered on the tunnel, with no intermediates in between. A leaf signed by an unregistered sub-CA doesn't qualify, even when the root above it is registered.

As for `ExtendedKeyUsage`, the extension may be absent, but when present it must include `serverAuth`. Reissue the certificate from a registered CA with `serverAuth` included. These rules apply only to certificates from your own PKI.